**Worked Example: From a Planning Chat to an xTiles Project**

Suppose someone has spent a Claude conversation planning a website relaunch and wants to keep the outcome. The xTiles plugin, listed in the Claude marketplace under the tagline "Projects that keep Claude in context," is described as serving this purpose. The tools below are matched to each step by their names.

**Step 1: Install.** The person opens claude.com/marketplace/plugins/xtiles and follows the "Add to Claude" link.

**Step 2: Capture the conversation.** The marketplace listing says that the plugin turns any conversation into a living xTiles project holding the next move, decisions, risks and open questions, kept up to date. For the relaunch, those could be the chosen launch week, the risk of a late design and an unanswered question about hosting. The tool named for building a project is `xtiles_create_project_from_markdown`.

**Step 3: Add more content.** Five other tools also create content from Markdown. One makes a view and four make tiles:

```
xtiles_create_view_from_markdown
xtiles_create_tiles_from_markdown_by_view
xtiles_create_tiles_from_markdown_in_view
xtiles_create_tiles_from_markdown_in_my_planner
xtiles_create_tiles_from_markdown_in_project_planner
```

**Step 4: Track the to-do items.** Tasks have their own set of five tools. New relaunch items would go through `xtiles_create_tasks`. Later, `xtiles_list_tasks` and `xtiles_get_task` would retrieve them, `xtiles_update_task` would change one, and `xtiles_delete_tasks` would remove those no longer needed.